When the server forgets a chat, a tabletop-game rules assistant apologizes and starts from a blank screen. Players then have to repeat their setup. The app runs on message threads (beta on the Claude API), and a `thread_not_found` 404 can be repaired from the app's own transcript:

1. Remove any `cache_control` breakpoints, the prompt caching markers, from earlier messages in that transcript.
2. Send all of it, new messages included, in a create request with `system` and `tools`. Omit a response that stopped with `schema_enforcement_failed`, a stop that can occur on models later than Claude 5.5.
3. Use the new response `id` as the next `previous_message_id`.

```python
replay = client.beta.messages.create(
    model="claude-opus-5-6",
    max_tokens=1024,
    system=rules_prompt,
    tools=rules_tools,
    messages=full_history,
    thread={"type": "create"},
    betas=["message-threads-2026-08-12"],
)
```

In this Python example, the following turn continues from `replay.id`.